A developer at a kayak-rental company has half-written an email to Anthropic. Her route-suggestion assistant's readable conversation records aren't headed to her bucket: on the Claude Console Workspaces page, **Cases, transcripts** under **Data retention** says **Not copied to your storage**.

She can repair this particular state herself. The workspace uses Enterprise Frontier Safeguards, in beta on Claude Platform on AWS, where **Safety Case and Transcript storage** decides where Anthropic sends the Transcripts and Safety Cases that her team reads. The steps are:

1. Go to the workspace's Data retention page at platform.claude.com/data-controls/retention.
2. Under **Safety Case and Transcript storage**, pick the bucket.
3. Click **Save**.

The email would be right in other cases. If **Cases, transcripts** were missing, or listed a bucket she hadn't selected, she would contact her Anthropic account team before sending real traffic.